**I'm new to publishing plugins in Anthropic's directory and keep seeing "refused" and "rejected." Are those just two words for the same thing?**

They differ in how much they stop. A refusal applies to a single version of your plugin. A rejection is broader: it halts the entire submission, and the submission stays halted until you resubmit it from the **Review** tab in the developer portal at claude.ai/directory/manage.

Both decisions can be appealed if you believe the directory got them wrong, using **Appeal this decision** on the plugin's page. Timing matters in each case. A new commit replaces a refused version and makes its appeal moot, and a rejection can no longer be appealed once you edit or resubmit the plugin.